**Finding the federation rules tied to one issuer**

Suppose you need to know which federation rules in your organization reference one particular federation issuer. The Claude API can do that filtering for you, so you don't have to fetch every rule and sort through them. Call the beta List Federation Rules endpoint, `GET /v1/organizations/federation_rules`, and put the issuer's ID in the `issuer_id` query parameter, which takes a string and is optional. Archived rules remain excluded unless the request also carries `include_archived=true`.